# Code review: a `Stop` hook helper in the Python Agent SDK

The change under review adds a helper for an application on the Python Agent SDK (`claude-agent-sdk`). A hook callback for the `Stop` event, which fires when execution is stopping, passes it a `StopHookInput` dictionary.

```python
def summarize_stop(hook_input: dict) -> dict:
    return {
        "prompt": hook_input["prompt_id"],
        "mode": hook_input["permission_mode"],
        "reply": hook_input["last_assistant_message"],
        "pending": len(hook_input["background_tasks"]),
    }
```

**Comment 1: inherited keys can be missing.** `prompt_id` (the UUID of the user prompt being processed) and `permission_mode` (the current permission mode) come from `BaseHookInput`, where both are `NotRequired`. The third optional base key, `effort` of type `HookEffort`, would need the same care.

**Comment 2: so can the `Stop` extras.** `last_assistant_message`, the text of Claude's most recent message, is optional. So is `background_tasks`, a `list[BackgroundTaskSummary]` of background work still in flight in this session.

**Comment 3: scheduled tasks are skipped.** A third optional key, `session_crons`, is a `list[SessionCronSummary]` of scheduled tasks scoped to the session. The summary should count those too.

**Comment 4: record `stop_hook_active`.** This boolean is required, so indexing it directly is safe. A value of `True` means that a stop hook has already caused Claude to keep going.

The revised version:

```python
def summarize_stop(hook_input: dict) -> dict:
    return {
        "prompt": hook_input.get("prompt_id"),
        "mode": hook_input.get("permission_mode"),
        "reply": hook_input.get("last_assistant_message"),
        "pending": len(hook_input.get("background_tasks", [])),
        "scheduled": len(hook_input.get("session_crons", [])),
        "continuing": hook_input["stop_hook_active"],
    }
```